Members of a pottery studio copy long glaze data sheets into a chat box by hand so that the studio's Claude assistant can answer mixing questions. They already have the links, and the developer wants to end the copying.

Claude Platform's web fetch tool suits this job. It is a stable feature that retrieves the full content of specified webpages and PDF documents and brings it into Claude's context. With the Python SDK:

```python
client = anthropic.Anthropic()

response = client.messages.create(
    model="claude-opus-5-6",
    max_tokens=4096,
    messages=[{"role": "user", "content": "Read https://example.com/celadon-glaze.pdf and list the ingredients."}],
    tools=[{"type": "web_fetch_20260318", "name": "web_fetch"}],
)
```

One warning applies before launch. Enabling web fetch where Claude processes untrusted input alongside sensitive data creates a data exfiltration risk, meaning that information could leak out through fetches. The tool should be used only in trusted environments or with non-sensitive data, and public glaze sheets are non-sensitive.